South Korean statutes and court precedents, the national open data catalogues of Japan and Singapore, and a Hong Kong collection can all be queried in one place. The Hong Kong material consists of spatial layers, data from the Monetary Authority, and the Hansard and bills of the Legislative Council. These four jurisdictions are among the seven served by Twinkle Hub, a Claude marketplace listing.